# Tracing the `AZURE_*` environment variables in an AKS pod that calls Claude

A pod on Azure Kubernetes Service (AKS) that reaches the Claude API through Workload Identity Federation (WIF) and Microsoft Entra ID depends on three environment variables that its manifest never declares. They come from Entra Workload Identity, which federates a Kubernetes service account with a user-assigned managed identity.

The `azure-workload-identity` webhook injects the variables when the pod meets two conditions. It carries the label `azure.workload.identity/use: "true"`, and its `serviceAccountName` points to an annotated service account:

```yaml
apiVersion: v1
kind: ServiceAccount
metadata:
  name: claude-inference
  namespace: inference
  annotations:
    azure.workload.identity/client-id: <IDENTITY_CLIENT_ID>
```

**`AZURE_CLIENT_ID`** traces back to that annotation. The webhook reads `azure.workload.identity/client-id` and passes the value to the pod. The value is the Client ID of the identity made with `az identity create`:

```bash
az identity show \
  --resource-group <RESOURCE_GROUP> \
  --name claude-inference-identity \
  --query clientId -o tsv
```

**`AZURE_FEDERATED_TOKEN_FILE`** is a file path. The file holds a service account token that Kubernetes projects into the pod, signed by the AKS cluster's OIDC issuer. Entra did not issue it. The pod redeems it for an Entra access token before contacting Anthropic.

**`AZURE_TENANT_ID`** is the third injected variable and identifies the Entra tenant.

The managed identity has a second identifier that is none of these three. Running the same `az identity show` command with `--query principalId` returns the Object (principal) ID. It surfaces as the `oid` claim of the Entra token, and the Anthropic federation rule matches on it. The Client ID therefore belongs in the Kubernetes annotation, while the Object ID belongs in the rule's `oid` match.